Porting a tool-response handler for Claude Managed Agents (beta) between SDK languages means renaming two fields. Go or C# code that confirms a tool call writes `ToolUseID`, PHP writes `toolUseID`, and Java writes `toolUseId`; each is the `tool_use_id` of a `user.tool_confirmation` event. For a custom tool's output, Go and C# use `CustomToolUseID`, PHP uses `customToolUseID`, and Java uses `customToolUseId`. Those three spellings stand for the `custom_tool_use_id` field of `user.custom_tool_result`.